**My project idea is still fuzzy and I honestly don't know all the risks yet. What will the scientific-problem-selection skill ask me if I pitch it?**

Uncertainty is allowed for. Under the "Pitch an Idea" option of this skill, from the bio-research plugin in Anthropic's anthropics/knowledge-work-plugins repository, Claude is instructed to answer your short pitch with a summary that notes the general area of research and restates the idea so that its kernel stands out. It then invites four details, which you may give briefly or answer by saying where you are unsure: what exactly you want to do, how you currently plan to do it, why it will be a big deal if it works, and what you think the major risks are.